**`context-management-2025-06-27` and `context_management`**

`context-management-2025-06-27` is the beta flag that the Claude Cookbook's cost optimization notebook (August 9, 2026) passes to enable context editing on the Claude API. The call goes through `client.beta.messages.create` in Anthropic's Python SDK, and the `context_management` parameter lists the edits: one for clearing thinking and one for clearing tool uses. `SONNET` is the notebook's Sonnet model ID, and `messages` is the conversation.

```python
r = client.beta.messages.create(
    model=SONNET,
    max_tokens=4096,
    messages=messages,
    betas=["context-management-2025-06-27"],
    context_management={
        "edits": [
            {"type": "clear_thinking_20251015"},
            {"type": "clear_tool_uses_20250919"},
        ]
    },
)
```